**Q: My Managed Agents agent handles really simple tasks. Can I put `"type": "disabled"` somewhere in its definition to skip the reasoning?**

There's nowhere to put it. In Claude Managed Agents, the agent definition has no `thinking` field, so you can't use one to switch thinking off or to configure it. Thinking, Claude's reasoning before it answers, is always on in this product, and Managed Agents sets its configuration.

The value you're remembering, `thinking: {"type": "disabled"}`, belongs to the Messages API, where it works only on models that accept it.

For simple tasks, set effort on the agent's model. Effort changes how readily and how deeply Claude thinks, and lowering it is the adjustment for routine work that costs too much or takes too long.